Two advisors at one firm disagree about whether a trust is over its limit for private investments. One counts only what the funds are currently worth; the other adds the money the trust has pledged but not yet paid in.

The alts-brief skill in Anthropic's Claude for Financial Advisors plugin recognizes that this choice materially changes the answer. When Claude compares alternatives with the target allocation, the skill has it state which basis it used: NAV (net asset value) alone, or NAV plus unfunded commitment, the part of a commitment not yet called. Unless the advisor has already said which basis the firm uses, Claude also asks in the brief's close whether the firm counts unfunded commitment toward the target. The two advisors can then see exactly which basis lies behind the percentage.